You build the container images yourself when putting self-hosted Claude Managed Agents on Kubernetes, targeting your nodes' architecture (for example `linux/amd64`) and tagging each with the release version that follows the `v` in the archive's name. The server and dispatcher builds point `-f` at `kubernetes/server/Dockerfile` and `kubernetes/dispatcher/Dockerfile`, giving `cma-server-image` and `cma-dispatcher`. The sandbox build uses a directory as its context instead:

```bash
docker buildx build --platform "$PLATFORM" -t "$REGISTRY/cma-sandbox:$TAG" --push kubernetes/sandbox
```

`PLATFORM`, `REGISTRY` and `TAG` hold the architecture, registry and version, and the result is `cma-sandbox`.